**Performance in the Claude for Manufacturing OEE reference**

The OEE reference of the `daily-production-report` skill in Anthropic's Claude for Manufacturing plugin defines the performance component as:

```
Performance = (ideal cycle time × total count) / run time
```

Ideal cycle time is the routing's standard time for the operation. Where a plant's routing standards are stale or absent, performance cannot be computed. A result above 100% means the part ran faster than its standard, which the file says usually indicates a wrong standard, so Claude is told to report it as a finding about the standard.